Imagine Claude builds a report in the code execution sandbox on the Claude API and returns a JPEG figure, a MOV animation, a text summary, and a PDF. After download through the Files API, the JPEG and the MOV each hold a signed manifest, while the text file and the PDF do not; an office document would be unsigned too. The dividing line is format support for C2PA Content Credentials, which also covers PNG, GIF, WebP, TIFF, HEIC, AVIF, SVG, MP4, MP3, WAV, FLAC, and M4A.